Someone has left a team at a toolmaking group, and a developer decides to swap out the credential behind a directory viewer that spans every subsidiary. The current key holds `read:org_audit`. The group's parent organization uses Centralized Management and includes a Claude Enterprise organization, so the replacement is created at https://admin.claude.com/api-keys under **Identity and access**.

Four scopes go on the new key in place of the old one:

- `read:compliance_activities`
- `read:compliance_user_data`
- `read:compliance_org_data`
- `read:rbac_groups`

Because Compliance API scopes are involved, the parent organization owner has to create it. The viewer also shows members, invites, and custom roles, and for those the developer needs a separate `read:members` key created in each organization. A tool that never reads members, invites, or custom roles can skip those extra keys. Once the viewer's calls succeed with the new credentials, the old key can be deleted.